**Stopping the "mounted drive path" prompt in Claude Code**

If you work on an external or mounted drive and Claude Code keeps asking about `Dangerous rm operation on mounted drive path`, you can silence that check for a session. The prompt shows up on macOS, Linux, and WSL for recursive removals of paths like `/Volumes/USB/build`. Export a variable first and start Claude Code afterward in that shell:

```bash
export CLAUDE_CODE_DISABLE_MOUNTED_DRIVE_RM_PROMPT=1
claude
```

The setting at work is `CLAUDE_CODE_DISABLE_MOUNTED_DRIVE_RM_PROMPT`, set to `1`. Expect some prompts to remain, because other checks can still stop an `rm` on a mounted drive.